**How to turn an expert's workflow into a Claude Cowork plugin**

Claude Cowork is Anthropic's desktop product for knowledge work, and a plugin is the package that specializes it for a team. These steps draw on Anthropic's guide to deploying Claude across an organization.

1. **Find a workflow that lives in one person's head.** The guide mentions a top account executive's renewal-prep playbook, a senior counsel's checklist for every MSA, and a RevOps lead's format for pipeline reviews. It argues that encoding such a method in a skill converts tribal knowledge into organizational infrastructure.

2. **Gather the documents the team already has.** Anthropic's own Legal plugin was built this way. A product lawyer made it in an afternoon by pointing Claude at the team's existing memos, risk frameworks and policy documents.

3. **Write the method as a skill.** Skills are markdown files that encode a workflow and tell Claude how the team does it. Colleagues can invoke one directly with a slash command, and Claude can also trigger it automatically when it recognizes that the skill is relevant.

4. **Give unattended work to a subagent.** Subagents are autonomous workflows that Claude runs end to end with no one watching, such as tracking regulatory filings across jurisdictions and flagging what is material, or checking a book of accounts for untracked revenue every Friday.

5. **Keep editing.** Plugins are file-based markdown, so they are portable and version-controllable, and anyone who can write a how-to doc can change them. Building one takes no engineering team. According to the guide, consistency improves because everyone runs the same playbook, and that playbook compounds as the team refines it.